# How to keep an MCP client's copy of a resource current

These steps follow version 2026-07-28 of the Model Context Protocol (MCP) specification and suit a client that has to notice when a particular resource, say `file:///project/src/main.rs`, changes on the server. Servers advertise support for such per-resource updates through the optional `subscribe` feature of their `resources` capability.

1. **Discover.** Send `resources/list` for the available resources and `resources/templates/list` for parameterized ones.
2. **Read.** Send `resources/read` with the URI to get the first copy of the contents.
3. **Subscribe.** Send a `subscriptions/listen` request and put the URIs to watch in `notifications.resourceSubscriptions`. The server confirms with `notifications/subscriptions/acknowledged`.
4. **Wait for changes.** Whenever a watched resource changes, the server delivers `notifications/resources/updated` on the stream that the listen request opened:

```json
{
  "jsonrpc": "2.0",
  "method": "notifications/resources/updated",
  "params": {
    "_meta": { "io.modelcontextprotocol/subscriptionId": 4 },
    "uri": "file:///project/src/main.rs"
  }
}
```

   The `uri` names the resource that changed, and `params._meta` holds `io.modelcontextprotocol/subscriptionId`. The related `notifications/resources/list_changed` message carries the same identifier in the same place.

5. **Read again.** Send another `resources/read` for that URI to obtain the updated contents.
6. **Handle both content types.** Resource contents are either text or binary. Text arrives in a `text` field, and binary data arrives base64-encoded in a `blob` field:

```json
{ "uri": "file:///example.txt", "mimeType": "text/plain", "text": "Resource content" }
```

```json
{ "uri": "file:///example.png", "mimeType": "image/png", "blob": "base64-encoded-data" }
```

Every request in these steps must include the required `_meta` request fields.